A family law professor notices that her students write the same few filings over and over, each time from a blank page. She owns polished models for two of them and nothing for a third.

Part 5 of the `cold-start-interview` skill deals with this. The skill sets up the legal-clinic plugin in Anthropic's claude-for-legal repository, and this part, on practice-area templates, is budgeted at 1-2 minutes. For each practice area the clinic handles, Claude asks which 3-5 documents students draft most often. Each listed document becomes a template that the drafting command `/draft` can start from, and anything not listed falls back to a generic first pass.

Her two existing models would be ingested as templates, and the third would be noted as one to build. Leaving a frequent filing off the list means students get only the generic version.